A team that runs some workloads through direct Messages API calls and others through Managed Agents can get automatic explanations of prompt cache misses for only the first group. The explanation comes from adding a `diagnostics` object to a `/v1/messages` request, which makes Claude Platform compare it with the request before. Managed Agents has no support for this comparison feature, whose name is cache diagnostics.